A phone's browser or a small browser window may be all the room that your product gets when someone signs up while adding your connector in Claude. Layouts that were checked only on a large display haven't been tested under those conditions. If you build on the beta for signing in with Claude, try the flow at a small size and confirm that it works on every page your connector shows during sign-up with Claude.